Text scrolls onto the screen as it is produced in a car-repair helper built on Claude Mythos 5.1. Mechanics step away to test a fix, and the developer wants a silent background request that stops the stored service manual from expiring. The fear is that changing how the response is delivered makes the request look new.

It doesn't. Claude prompt caching matches on the prompt prefix (`tools`, then `system`, then `messages`), and streaming is a transport option outside that prefix. The silent request is a keep-alive, used on Claude Fable 5.2, Claude Fable 5.1 and the Mythos counterparts: the previous request re-sent with `max_tokens: 0` shortly before the 5-minute entry would expire. `stream: true` is rejected with `max_tokens: 0`, so turn it off for this single request, which costs nothing:

```json
"max_tokens": 0,
"stream": false
```

Ordinary replies keep streaming as before.